`{"type": "policy"}` is the value of `efs_edc_20261119` in a Claude API user profile's `policy_attestations` for a customer who meets zero data retention (ZDR) criteria that Anthropic approved in writing. It names no eligibility list version. The update needs the `platform-efs-attestation-2026-11-05` beta, and it returns `400` if your organization has to name a list version.

```json
{
  "policy_attestations": {
    "efs_edc_20261119": {"type": "policy"}
  }
}
```